# Design note: one format per thread, and the right SDK call for each request

This note records three decisions for services that use JSON outputs on the Claude API. JSON outputs belong to structured outputs and make Claude answer in the schema given in `output_config.format`.

**Decision 1: The Ruby service defines schemas as classes.** A subclass of `Anthropic::BaseModel` declares the fields:

```ruby
class ContactInfo < Anthropic::BaseModel
  required :name, String
  required :demo_requested, Anthropic::Boolean
end
```

It is passed to `client.messages.create` as `output_config: { format: ContactInfo }`. The Ruby SDK handles deriving and transforming the JSON schema, and callers read a typed object from `message.parsed_output`.

**Decision 2: A conversation thread keeps a single format.** Prompt caching is used on long threads, and altering `output_config.format` invalidates whatever prompt cache that thread has. Sending a different Ruby class midway changes the format, so the class is chosen when the thread begins. Token estimates also include a small allowance for the system prompt that Claude automatically receives to explain the format. That prompt slightly increases input tokens and is charged like any other system prompt.

**Decision 3: Requests with server tools avoid the Python and TypeScript parse helpers.** The research workers are written in those two languages and enable web search, a server tool. Claude can write text or JSON around a tool call, which lands in an earlier block, so the answer must come from the last `text` block. Both SDKs' parse helpers take the first `text` block instead. These workers therefore call `client.messages.create()` and extract the last `text` block themselves.